Claude Models on Google Cloud (Anthropic managed) has its rate limits managed by Anthropic, which also operates the Claude API behind that offering. Claude Models on Google Cloud (Google managed) has its rate limits managed by Google Cloud, where Claude runs as part of Agent Platform. On each offering, responsibility for rate limits follows the company named in the parentheses.